**How do we tell whether our Claude Code approval-gate hooks are working?**

An approval gate here is a hook, a script that runs before Claude acts and can allow, ask, or block. Track two measures.

The leading indicator is the time spent waiting on each approval gate. Claude Code's OpenTelemetry permission decision events support this: each records a timestamp, an allow or block verdict, and whether a hook decided. Exporting them takes `CLAUDE_CODE_ENABLE_TELEMETRY` and `OTEL_LOGS_EXPORTER`. Builds released before mid-November 2026 leave no such record when a managed hook refuses a direct tool call.

The lagging indicator is gate violations that reach production. Pull them from your incident tracker and compare the period before the hooks with the period after.